In the "Ship Your First Managed Agent" workshop sample (GitHub repository anthropics/cwc-workshops), the file `memory-seed/postmortem-conventions.md` sets the rule "One incident per root cause." A page here is an alert sent to the on-call engineer. If two pages share a root cause, the postmortem writes them up as one incident and lists the second page as a symptom. The number of incidents therefore follows the number of root causes and can be smaller than the number of pages.